User profile creation on Claude Platform on AWS happens in your organization on that platform. Calls use the platform's own base URL and authentication, and the calling principal, meaning the identity that makes the call, needs the user profile IAM actions. A user profile is the record whose ID attributes requests to an end customer. When this organization creates the profiles, you don't have to link anything before sending their IDs.